Validation for Anthropic's directory blocks a Claude plugin that declares no license. A developer can avoid the block in either of two ways: set `license` in `plugin.json`, or place a `LICENSE` file in the plugin folder. If a manifest line like the one below is removed, the `LICENSE` file has to be added in its place.

```json
"license": "MIT"
```